# Worked example: who received roles, and whose access came back

An administrator has fetched a page of results from the Claude Compliance API endpoint `GET /v1/compliance/activities` and wants two answers from its `data` array: which members received parent-organization roles when centralized management began, and which members regained access to projects they own.

**Enrollment.** An activity of type `parent_organization_centralized_management_enrolled` (`ParentOrganizationCentralizedManagementEnrolled`) records that a parent organization was enrolled in centralized management. It has an `actor`, and its `parent_organization_id` string identifies the enrolled parent organization. The optional `members` array lists the members granted parent-organization roles at enrollment. Every entry holds a `user_id`, which is the tagged ID of the member's account, and a `role` of `"admin"`, `"owner"` or `"unspecified"`.

**Restored access.** An activity of type `owned_projects_access_restored` (`OwnedProjectsAccessRestored`) records that access to owned projects was restored. It also has an `actor`. Its `user_id` is the tagged ID of the affected member when that member is known, so the field may be absent or null.

This Python function works on the parsed JSON response:

```python
def report(page):
    for activity in page.get("data", []):
        kind = activity.get("type")
        if kind == "parent_organization_centralized_management_enrolled":
            print("Enrolled:", activity["parent_organization_id"])
            for member in activity.get("members", []):
                print("  ", member["role"], member["user_id"])
        elif kind == "owned_projects_access_restored":
            print("Restored for:", activity.get("user_id") or "unknown member")
```

A page can contain fewer than `limit` activities while `has_more` is `true`, so the administrator keeps paging until `has_more` is `false` and runs `report` on each page.